**Scope of the MCP tunnel compromise response on a shared cluster or host**

The MCP tunnel compromise response in Claude Enterprise is carried out tunnel by tunnel, shutting each affected one down and replacing it. When the trigger is a suspected intruder in a cluster or host that runs the tunnel stack, the scope is every tunnel that has an install there. For example, if one cluster holds installs for two different tunnels, you respond for both of them.